**Q: Setting up risk detection email on self-hosted Managed Agents, and I get `the certificate is not valid for the configured host`. I assume I need to add a certificate authority somewhere?**

This one is about the name, so adding an authority isn't the fix. The value of `mail.host` on your self-hosted Claude Managed Agents server has to be a name that the certificate lists. Suppose the certificate names `smtp.example.com` while `mail.host` holds an internal alias such as `mailrelay`. Change `mail.host` to `smtp.example.com`, and restart the server.

Trust problems produce a different message, `the certificate is signed by an authority this host does not trust`. Both are mail errors, so they appear in the server log and in the output of the `check-mail` command.